**claude.ai says "Creating tunnel tokens is turned off for this organization". I'm an Owner and never turned anything off. Is our MCP tunnel down now?**

The message by itself doesn't break a running tunnel. Tokens that already exist continue to work until their expiry.

For MCP tunnels in Claude Enterprise, both token types, connect tokens and setup tokens, follow the organization's setting for allowing new API keys. When new keys aren't allowed, new tunnel tokens can't be created either, and an Owner sees this message.

Ask your Anthropic account team how to allow new API keys. Make that request before a connect token expires, since you can't create its replacement while the setting blocks new tokens.